The `a:` and `s:` filters narrow the session list in Claude Code agent view, the research-preview screen opened with `claude agents`. Put the filter at the start of the dispatch input, the prompt field at the bottom, and the list updates as you type. `a:<name>` shows sessions running the named agent. `s:<state>` accepts either a session state, as in `s:working`, or a group header, as in `s:ready` for the `Ready for review` group. `s:blocked` lists everything that is waiting on you.